Providing clear language context is one of Anthropic's best practices for multilingual work with Claude. It means stating explicitly which language the input is in and which language the output should be in. Claude is able to detect the target language automatically, yet the explicit statement improves reliability. A related tip addresses fluency: the prompt can ask Claude to use "idiomatic speech as if it were a native speaker."